`Plugin "<name>" not found in marketplace "<marketplace>"` is a Claude Code install error. It sometimes carries a refresh hint: `Your local copy may be out of date — try claude plugin marketplace update <marketplace>` or `The marketplace couldn't be refreshed (...)`. Either hint means that Claude Code didn't refresh the marketplace, which is the catalog plugins are installed from, before it looked up the name. Being offline is one cause. Refresh by name, then install again:

```text
/plugin marketplace update <marketplace>
```

If the retry prints the same message, check the plugin's name.